A CAPTCHA shown by a website can interrupt a scheduled task in Claude Cowork, the feature in which Claude runs described work on a recurring schedule. When a site that the task visits shows a CAPTCHA, the scheduled task may wait for the person's answer, or it may finish its run without that site.